**Q: Isn't a Google Cloud Storage bucket just another destination? I assumed I could follow the normal change-bucket steps to leave S3 for Cloud Storage in Enterprise Frontier Safeguards.**

**A:** That assumption doesn't hold for this move. With Enterprise Frontier Safeguards (EFS), which is in beta, the steps of creating a new bucket, connecting it and selecting it in each workspace cover a move from one customer-owned Amazon S3 bucket to another. Going from an S3 bucket to a Google Cloud Storage bucket starts with a conversation with your Anthropic account team, because Anthropic limits the number of buckets. Raise it with them before you plan the migration, and leave the S3 bucket and Anthropic's access to it in place in the meantime.